**Searching an SDK for the tool-call setting**

A Go developer who wants to control whether Claude calls a tool should look for a capitalized name with no underscore. The setting is `ToolChoice` in the Go SDK, and the C# SDK spells it the same way. Someone working in PHP or Java looks for `toolChoice`. All of these refer to the single Messages API parameter `tool_choice`, whose four options are `auto`, `any`, `tool` and `none`.